**Q: Slash commands in the Common Room plugin?**

The Common Room plugin for Claude has two, intended for complex workflows that benefit from being invoked explicitly:

```
/generate-account-plan <company>
/weekly-brief [date range]
```

The first takes a company and produces a comprehensive strategic account plan, with stakeholder mapping, engagement analysis, opportunities, risks and action items. The second generates a full weekly prep briefing. You can give `/weekly-brief` a date range, and if you leave it out, the briefing defaults to the next 7 days. The plugin's ten skills work differently: Claude loads them automatically when you describe a task in conversation.